**Fixing many notes with one request**

A product manager's team renamed their app, and the old name is scattered through the notes Claude keeps about his work. Opening each note to fix it looks tedious.

In Claude Desktop 20.10192.0 or later on third-party (3P), the **Claude's memory** page has a box in which he tells Claude what to change. He reaches the page from **Settings > Your Claude** by clicking **Open** next to **Claude's memory**, which is available where sessions run on the device and the configuration turns on the Claude tab. He describes the rename, and Claude adds, edits, or deletes notes in response.

Such a change involves the organization's inference provider. Claude Desktop sends it the list of notes, along with the notes that Claude reads to make the change.